**If we lengthen retention, does expired content come back?**

*Our custom conversation retention period turned out to be too short. I figured raising it would make older local session transcripts reappear in the Compliance API.*

Content that has already expired stays gone. For local sessions (sessions on users' machines, in Claude Enterprise organizations), a change to the period acts in two separate ways.

The first concerns what is returned. From the moment the setting changes, the local session endpoints leave out any activity older than the organization's current period, so shortening it hides older activity right away.

The second concerns storage. Every captured message is kept for whichever period was in force at the time of its capture. A message captured under your short period expired on that schedule, and a longer setting applied afterward cannot restore it. Messages captured after the change get the new period.